The `/ai-inventory` skill of the ai-governance-legal plugin describes the last three EU AI Act Annex III high-risk areas as follows. Law enforcement covers risk assessment, polygraphs, deepfake detection, reliability of evidence and profiling. Migration, asylum and border control covers risk assessment, travel document verification and examination of applications. Administration of justice and democratic processes covers research and interpretation, and influencing elections. These descriptions are summaries tagged `[verify against current AI Act text — Annex III]`.